While adding Claude Code to her team's existing dev container (the shared Docker environment her engineers code in), a mobile backend developer finds Anthropic's example setup and wonders whether she has to bring all of its files along for things to work.

She doesn't. The Claude Code reference dev container configuration, found in the `.devcontainer` directory of the `anthropics/claude-code` repository, consists of three files:

- `devcontainer.json`
- `Dockerfile`
- `init-firewall.sh`

None of the three is required when Claude Code is added to her own dev container through the Claude Code Dev Container Feature, which installs Claude Code into any dev container. The files show one way to combine the pieces. She can add the feature to her current setup, read the three files for ideas, and leave them out of her repository.